Setting the API key, pushing the Docker image and redeploying the service all require identifiers that appear after `cdk deploy` finishes, so they should be saved at that point. The secret is identified by `AnthropicApiKeySecretArn`, the image destination by `EcrRepositoryUri`, and the ECS resources by `EcsClusterName` and `EcsServiceName`. Two more values, `EfsFileSystemId` and `LogGroupName`, complete the set. These are the six stack outputs of the AWS CDK stack in the archived repository anthropics/riv2025-long-horizon-coding-agent-demo.